A changelog writer turns git commits into release notes through the Claude API. Its maintainer intends to collect test cases first and decide later how often to repeat each one.

Those two decisions belong in one budget, made when the eval set is sized. Case count n and rep count R reduce the same noise: for a pass rate, the noise floor is roughly `1/sqrt(n·R)`, so both feed one product. Fifty cases at 4 reps and 100 cases at 2 reps each give about ±7 points by that estimate.

The two levers differ in price. More reps cost the least, and a paired design, which compares variants on the same cases, makes them go further. More cases come next in cost. The maintainer starts from the smallest improvement she would ship, then picks n and R together so the noise floor falls below it.